**We already send the computer use tool and several of our own tools to Claude. Will adding browser use force an upgrade or a separate request?**

Neither is needed. Declare `browser_toolset_20260801` in the same `tools` array as your custom tools and other Anthropic-provided tools. That includes any version of the computer use tool that your model accepts, provided the model also supports the browser use tool, as `claude-sonnet-5-5` and `claude-opus-5-5` do.

The two tools work independently, and their coordinates refer to different spaces. Browser use coordinates are viewport pixels, while computer use coordinates are desktop screenshot pixels. A click position from one tool's call therefore belongs to that tool's handler and shouldn't be passed to the other.